**I set parentSettingsBehavior to merge, and the overridden warning about excluded commands is still there. How do I get rid of it?**

Merging won't help in this case. With `sshHostSandboxUnavailable` set to `refuse`, Claude Desktop shows the `overridden` warning in an SSH session when Claude Code on the host reports entries in `sandbox.excludedCommands`, the list of commands that the sandbox doesn't cover. Setting `parentSettingsBehavior` to `"merge"` leaves that warning in place. To clear it, delete the entries in two places: the SSH user's `~/.claude/settings.json` on the host, and the Claude Code managed settings that apply on that host. Check both locations, since excluded commands can come from either one.